When a runner switches a training coach app from outdoor routes to treadmill workouts, the weather lookup should disappear. The Python code, which calls Claude Haiku 5.5, reacts to the toggle by appending the revocation first and the runner's next message after it.

That order breaks a placement rule of mid-conversation tool changes, the Claude API beta for adding and removing tools between turns. The system message carrying a `tool_removal` block must come immediately before an assistant message or be the final entry in `messages`. Placing it ahead of a user message satisfies neither condition. The fix is to append the runner's message first and the removal last:

```python
messages.append({"role": "user", "content": "Plan my treadmill intervals."})
messages.append({"role": "system", "content": [
    {"type": "tool_removal", "tool": {"type": "tool_reference", "name": "get_weather"}},
]})
```

The request carries the beta header `inline-tools-2026-09-15` or `mid-conversation-tool-changes-2026-07-01`; on Bedrock Mantle and Vertex only the latter exists.